A platform team that maintains Python, Ruby and Go services and also scripts with Anthropic's command-line tool has only one target number to remember for Claude API version `2026-10-21`. The `anthropic` package for Python, the `anthropic` gem for Ruby, the Go SDK and the `ant` CLI all first use that API version at 2.0.0. For the two Go modules, the SDK and the CLI, the module path also gains `/v2`. Services that call a model numbered 4.6 or lower on Amazon Bedrock hold off on the SDK upgrade, since `2026-10-21` there covers only Claude 4.7 and later models.